**Q: I'd rather see my region and project written in the code for Claude on Vertex AI. If I do that, do I also have to wire up the Google login myself?**

No extra wiring is needed. The `AnthropicVertex` client in `@anthropic-ai/vertex-sdk`, the TypeScript/JavaScript library for calling Claude via Google Vertex AI, automatically uses the default Google Cloud authentication flow. You can set the region and project in the constructor with the `region` and `projectId` options and leave authentication to that default:

```js
import { AnthropicVertex } from '@anthropic-ai/vertex-sdk';

const client = new AnthropicVertex({
  region: 'global',
  projectId: 'my-project-id',
});
```

Replace `my-project-id` with the ID of your own project. This example sets `region` to `'global'` and passes no authentication option.